**Manual resuming in Resumable Messages**

Resumable Messages is a beta feature of the Claude API that lets one assistant turn span several requests. Manual resuming is the approach an application takes when it doesn't use the SDK's automatic resuming. The application sends a first request that enables the feature. If the response pauses, it carries a resumption token, and the application returns that token in the next request. A resuming request can pause as well, so the application keeps sending back the token of each paused response until the turn ends.